**`passed`, `matches_profile`, `exceeds_baseline` and `review`**

Each of these four `status` values in Claude's Compliance API security posture response (`GET /v1/compliance/organizations/{organization_id}/security_posture`) relates a control's current value to the recommended value of the standard profile, the profile that every organization is rated under. `passed` means that the current value meets the recommended value. `matches_profile` means that the two are equal. `exceeds_baseline` means that the current value is stricter than recommended, and `review` means that it is looser than recommended.